**Q: I'm new to this. If Brex already has a good language model in Claude, what else does it need Amazon Bedrock for?**

Jin Shao, a software engineer at Brex, addressed this in Anthropic's customer case study. Shao's point is that a large language model (LLM) is only one part of a working product: "Building effective AI applications requires more than just an LLM model—you need knowledge bases, prompt management systems, and robust security controls." According to Shao, Amazon Bedrock provides all of these capabilities in one place, which reduces Brex's integration overhead. Shao also said that deploying Claude in Amazon Bedrock gives Brex seamless integration with its existing Amazon Web Services (AWS) infrastructure and services.